**A colleague says a plain navigation can execute code in the tab. Is that real?** *We wrote our own driver for Claude's browser toolset in the Python SDK and never turned scripting on, so I dismissed it.*

Your colleague is right. In the browser toolset (beta, Python and TypeScript SDKs), a `navigate` call whose URL starts with `javascript:` runs that script in the page that is currently open. Leaving the `javascript_exec` member off disables only that member, and it has no effect on what `navigate` does with such a URL. The driver, meaning the code you supply to operate the browser, must refuse `javascript:` URLs. Check how your `navigate` implementation handles that scheme.